Site operators who want to recognize traffic from Claude Code, Anthropic's terminal coding tool, and allowlist it in `robots.txt` need an identifier to match. Release 2.1.83 provided one by changing how the `WebFetch` tool presents itself to websites. With that version, `WebFetch` began identifying as `Claude-User`.